**Q: What separated the Anthropic teams that got the most out of Claude Code?**

They treated it as a thought partner rather than a code generator. That was the conclusion of "How Anthropic teams use Claude Code", the article Anthropic published on July 24, 2025 after interviewing its employees. Anthropic said Claude Code, an agentic coding tool, works best when teams focus on the human workflows that it can augment. The most successful teams, in Anthropic's account, did three things: they explored possibilities, they prototyped rapidly, and they shared their discoveries across technical and non-technical users.